**Is there a Claude plugin for wflow.com, and what does it need to run?**

Yes. Wflow is a plugin listed in the Claude marketplace, and its listing describes it as "Agent skills for wflow.com document approval workflows". It has one stated requirement: the wflow MCP server. MCP is the connection through which the plugin's skills work with wflow.com, and the connector included in the plugin, also called Wflow, connects to mcp.wflow.com. The skills bundled with it cover tasks such as designing approval paths, producing audit-trail PDFs, importing issued invoices, finding missing recurring invoices and managing users.